The frontend-design skill, which Anthropic published as an example in its November 19, 2025 article on creating Skills, sets a standard for the code Claude writes once a design direction is chosen. A skill is a SKILL.md file of custom instructions for a specific task. This skill tells Claude to implement working code in HTML/CSS/JS, React, Vue or similar, and it lists four qualities the code must have: production-grade and functional, visually striking and memorable, cohesive with a clear aesthetic point of view, and meticulously refined in every detail.